**I'd rather stay in plain shell. What does a Bash status line for Claude Code with model, cost and time look like?**

Claude Code pipes JSON session data to the script, so capture stdin with `input=$(cat)` and pull out fields with `jq`. The `// 0` in the cost and duration filters substitutes zero when a value is null, and `printf '$%.2f'` formats the estimated cost in dollars.

```bash
#!/bin/bash
input=$(cat)

MODEL=$(echo "$input" | jq -r '.model.display_name')
COST=$(echo "$input" | jq -r '.cost.total_cost_usd // 0')
DURATION_MS=$(echo "$input" | jq -r '.cost.total_duration_ms // 0')

COST_FMT=$(printf '$%.2f' "$COST")
DURATION_SEC=$((DURATION_MS / 1000))
MINS=$((DURATION_SEC / 60))
SECS=$((DURATION_SEC % 60))

echo "[$MODEL] 💰 $COST_FMT | ⏱️ ${MINS}m ${SECS}s"
```

Save it as `~/.claude/statusline.sh`, run `chmod +x` on it, and point the `command` of your `statusLine` setting at that path.